`Shift+Up` and `Ctrl+X =` are Claude Code shortcuts that raise the effort level, the setting that trades token spend against capability, by one step, such as from medium to high. `Shift+Down` and `Ctrl+X -` lower it by one step. Press them in the prompt input; the new level holds for the current session only. For the `Ctrl+X` pair, release Ctrl before the second key, since terminals such as Apple Terminal don't send `Ctrl+=`. The shortcuts have version, model and provider requirements and aren't available through a Claude apps gateway.